**Q: I'm busy, honestly. When several things look off in my payroll, why does the Small Business plugin from Anthropic want them reviewed one by one rather than in a single confirmation?**

Its payroll-prep skill tells Claude not to batch the review of flags, meaning the anomalies found in a run. The skill's reasoning is that a prompt like "Three flags, all look minor, proceed?" simply gets a yes. It gives this as the bad form:

```
3 anomalies found. Review and confirm to proceed.
```

Claude is instead told to ask a separate question for each flag, naming the person, the day and the dollars, with each answered one at a time and recorded. Separate questions get real answers because the owner is thinking about one person at a time.